The `/matter-intake` skill, part of the litigation-legal plugin in Anthropic's claude-for-legal repository, does not decide a matter's initial theory. That theory is the one-paragraph account gathered at intake: our story, their story, the pivot fact and the initial posture. The skill captures what the user says on these points, and it does not invent a theory of its own.